**Is SEP-3392 still the rulebook for how MCP extensions mature? I want to cite it in our design notes.**

You can cite it as the design that was accepted, but it may not reflect today's requirements. SEP-3392, "Extension Lifecycle", is a Model Context Protocol (MCP) proposal of type Process. Peter Alexander (@pja-ant) wrote and sponsored it, it was created on 2026-09-25 as PR #3392, and it reached Final status. A Final SEP is preserved as a historical record, which means that changes made to the protocol after finalization do not appear in its text. For authoritative requirements, check the current MCP specification and its changelog.